**Q: Can my scanner skip text inside `<system-note>` tags, since Anthropic wrote it?**

I scan Claude Tag transcripts from the Compliance API's remote session endpoints. I also log empty tag pairs as redactions.

**A:** Both assumptions are unsafe. Anthropic does use `<system-note>` and `<session-context nonce="...">` around text that it adds for Claude, but a person can type the same tags into a message. The tags alone don't prove who wrote the text, so include whatever lies between them in scans and reviews.

As for empty pairs, the transcript can omit some or all of the text between tags that Anthropic added, and no field marks the omission. The tags stay, so you may see this:

```
<system-note></system-note>
```

An empty pair doesn't prove that text was removed, since a person could have typed it.